**The `document` block in an `ant` `--message` value**

A `document` content block carries a PDF to Claude through the Claude API. In Anthropic's `ant` CLI it goes inside the structured `--message` flag, with a `source` of `type: base64` and `media_type: application/pdf`. Its `data` field holds an `@file` reference, a quoted string beginning with `@` that `ant` replaces with the file's contents, base64-encoding binary files automatically. A `text` block beside it gives the instruction.

```sh
ant messages create --model claude-opus-5-6 --max-tokens 1024 \
  --message '{role: user, content: [
    {type: document, source: {type: base64, media_type: application/pdf, data: "@./scan.pdf"}},
    {type: text, text: "Extract the text from this scanned document."}
  ]}'
```